**Q: Newbie here. What exactly is a "worker" in self-hosted Claude Managed Agents, and does Anthropic run it for me?**

A worker is a program that takes work from the server and runs the agent's shell and file tools inside a sandbox. The sandboxes are yours to operate, as are the server and its database.

The detail to remember is networking. A worker has the network access that you grant to the container, VM, or other sandbox it runs in, and each command that the agent runs through the worker has that same access. If the sandbox can reach an internal host, the agent's shell commands can reach it too. The server's own limited list of destinations doesn't apply to workers, so set network limits on the sandbox itself.